**Getting a file's content through the Claude API**

A developer who holds the ID of a File and wants its content sends an HTTP GET request. The path starts with `/v1/files/`, continues with the file's ID and finishes with `/content`. In the Claude API this operation is called Download File, and it belongs to the beta Files API. Against `api.anthropic.com`, the full URL looks like this, with `$FILE_ID` holding the ID:

```
https://api.anthropic.com/v1/files/$FILE_ID/content
```